**I'm putting together a city break and I'm curious what I'd see. If I just ask Claude about a city with the Civitatis plugin added, do I get a long wall of text, or something I can browse?**

You get something to browse. When you ask the Civitatis plugin, from the Claude marketplace, about a city, it returns an interactive carousel of top-rated activities. The carousel shows prices, duration and categories for the activities in it. If the selection is too broad, you can filter it by type. Walking tours, museums, food experiences and free tours are among the types you can filter by, and there are more beyond those four.